**`amount` in a Get Cost Report cost item**

`amount` gives the cost of an item in a response from the Claude API's legacy `GET /v1/organizations/cost_report`. It is a decimal string in the lowest currency unit, which means cents rather than dollars, and it can include fractions of a cent.

```json
"amount": "123.78912",
"currency": "USD"
```

This pair stands for about $1.24, not $123.79. The `currency` code is currently always `"USD"`. Get Cost Report is part of the legacy Usage and Cost API, so new integrations should call `GET /v1/organizations/analytics/cost`.